**Need a rule of thumb for picking the bucket holder in Enterprise Frontier Safeguards**

I onboard many companies onto our platform and want a quick test for when a customer should bring their own bucket and key.

Ask two questions. Must this customer keep safety data in their own cloud account? Must they be able to revoke their key? A yes to either one is the case for a customer's own bucket and key under Enterprise Frontier Safeguards (EFS).

Then check your own requirement. A customer's team can read the Transcripts (readable copies of prompts and responses) and Safety Cases in their bucket, and these show part of your prompts and instructions. If you need to keep your prompts from that customer, hold the bucket yourself.